**Suppose the server-side fallback beta is in play. Might a strict image slip through to Claude shrunken anyway?**

No. Once an image block in a Messages request carries `"transformations": { "oversized_image": "error" }`, that image never reaches a Claude model resized. The guarantee holds in every mode of the server-side fallback beta.

It also covers the case where the API can't measure the image. A marked image whose dimensions cannot be determined is rejected and not passed along. That rejection has its own wording: it reports that the image's source dimensions could not be determined. It differs from the usual resize message, which names the image's dimensions and the largest size that fits, so error-handling code should expect both messages.